**Why Claude for Desktop may show no MCP interface elements**

Claude for Desktop does not display its UI elements for the Model Context Protocol (MCP) until one or more servers are properly configured. Getting them to appear takes three actions: add a server entry to the app's `claude_desktop_config.json` file, save it, and restart the app. The entry belongs under the top-level `mcpServers` key, where a server is listed by its name together with the `command` and `args` used to launch it.